`enabled: true` on `web_search` and `web_fetch` is required on a Claude Managed Agents agent whose job reads live web data, current prices for instance. That setting alone is not enough in an environment with `limited` networking. There the two tools reach only hosts named in `allowed_hosts`, and when none are listed they return no page or search result. The Python toolset entry that switches them on looks like this:

```python
{
    "type": "agent_toolset_20260401",
    "default_config": {"permission_policy": {"type": "auto"}},
    "configs": [
        {"name": "web_fetch", "enabled": True},
        {"name": "web_search", "enabled": True},
    ],
}
```